**The Exhibitors tag of the Zoom Events API**

Exhibitors is a six-operation tag in the Zoom Events API, according to the Events reference in the partner-built Zoom plugin of Anthropic's `knowledge-work-plugins` repository. Five operations list, create, read, update and delete exhibitors, and the sixth lists sponsor tiers:

```
GET    /zoom_events/events/{eventId}/exhibitors                getExhibitors
POST   /zoom_events/events/{eventId}/exhibitors                createExhibitor
GET    /zoom_events/events/{eventId}/exhibitors/{exhibitorId}  getExhibitorInfo
PATCH  /zoom_events/events/{eventId}/exhibitors/{exhibitorId}  updateExhibitor
DELETE /zoom_events/events/{eventId}/exhibitors/{exhibitorId}  deleteExhibitor
GET    /zoom_events/events/{eventId}/sponsor_tiers             ListSponsorTiers
```